A mobile developer, Tomás, got a teammate's sign-off before lunch. Afterward he pushed one more commit that reworked a screen's layout, and the status on his pull request now reads differently. He wonders whether something broke.

This is how Claude Approvals behaves. It evaluates a pull request after events such as a push or an approval, and it reports the approval status in the title of the **Claude Approvals** check, the text beside the check's name. That title can change at each evaluation. After a push that changes the diff, earlier approvals can stop counting, which can explain what Tomás sees.

He should read the title again after every push or approval and do what the current one calls for. If it shows that Approvals is waiting on human review, he asks someone with write access to approve.